A trade journalist is comparing how one vendor uses AI in three very different sectors. Her editor's question is simple: does the software act alone, or do people stay in charge, and is the answer the same everywhere?

The vendor is UST, a global digital transformation company, and its case study on claude.com gives one answer for all three sectors. In each industry, UST pairs Claude with human approval steps and audit controls.

That statement covers UST CarePath in healthcare, which turns scattered claims and care data into clear next steps. It covers UST IntelliOps in telecom, which predicts cellular network failures and cuts alert noise. It also covers UST FinX in banking, which embeds Claude-powered agents into bank operations. CarePath offers her the most specific illustration, because human approval comes before any member-facing recommendation.